**Why real targets are harder than the practice target**

Most real binder design targets have at least one complicating feature, according to the sample README of binder-gauntlet in anthropics/life-sciences. They may be flexible or made of several domains, may lack a complex structure from which to argue a site, may present a face that is membrane-proximal or shielded by glycans, or may be rarely seen by structure predictors. The README calls every one of these cases harder, and none is covered by the skill's PD-L1 sample.